A plant manager asks for a dashboard and expects it on screen when the run ends, not a page of stored notes. The person sees whichever artifact was published last, so Claude for Manufacturing (an unmaintained reference plugin in anthropics/claude-plugins-official) fixes the order in `shared/replies.md`. When a run publishes its own result, such as a dashboard, register or report page, and also saves one of the three memory pages (setup, rates or Open work), it saves the page first and publishes the result last. Sometimes that order can't be kept, as on a first run that needs the result's URL for `## Dashboards`. The skill then finishes by opening the result, using `Artifact` action `open` with its URL or the same call in `mcp__claude-artifacts__*`, and ends the reply with the link. It never ends on a memory page unless saving it was the whole request.